Leila builds internal tools at a marketing firm that already automates work through Zapier. She wants Claude to use those third-party tools, but she has no time to write and maintain connection software.

The MCP connector on the Anthropic API, announced in public beta on May 22, 2025, lets developers connect Claude to any remote Model Context Protocol (MCP) server without writing client code. An MCP server exposes tools that Claude can call. To use the connector, Leila adds a remote MCP server URL to her API request, and the server's tools become accessible. Anthropic names Zapier and Asana among the providers of remote MCP servers that work this way, and lists more remote MCP servers in its documentation. Anthropic notes that this lets developers add capabilities without building one-off integrations.